**`run_conversation`: a basic Python tool loop for the Claude API**

`run_conversation(messages)` is a function you write to drive a conversation with tools. It calls Claude, records and prints the reply, exits when `stop_reason` is not `"tool_use"`, and otherwise runs the tools and appends their results. After the loop it returns `messages`. The names `chat`, `add_assistant_message`, `text_from_message`, `run_tools` and `add_user_message` are your own helper functions, and `get_current_datetime_schema` is the schema for your tool.

```python
def run_conversation(messages):
    while True:
        response = chat(messages, tools=[get_current_datetime_schema])
        add_assistant_message(messages, response)
        print(text_from_message(response))

        if response.stop_reason != "tool_use":
            break

        tool_results = run_tools(response)
        add_user_message(messages, tool_results)

    return messages
```